**The `folder` parameter of `claude://code/new`**

`folder` is an optional parameter of `claude://code/new`, the deep link that opens Claude Code in Claude Desktop on macOS, Windows, and Linux. Its value is an absolute path, URL-encoded, to use as the session's working directory.

```
claude://code/new?folder=%2FUsers%2Fme%2Frepo
```

This link proposes `/Users/me/repo`. Two conditions apply. Claude Desktop asks the user to confirm the folder before it's used, even when the folder was trusted earlier. Also, if the link repeats `folder`, only the first value is currently applied.